`settings.json` is the Claude Code file for permissions, hooks, environment variables, and model defaults. It exists at project scope (`.claude/settings.json`) and at global scope (`~/.claude/settings.json`). Three keys cover common changes:

- `permissions` allows or blocks specific tool calls.
- `hooks` runs a script before or after tool calls, and can also allow or block specific tool calls.
- `env` sets environment variables for the session.